**Code review: one catch clause for every failure**

The pull request adds a chat call to an iOS 27 (beta) Swift app that uses Claude for Foundation Models (`ClaudeForFoundationModels`), the beta package that supplies Claude as a model for Apple's Foundation Models framework. Its `session` is a `LanguageModelSession` created with a `ClaudeLanguageModel`.

Submitted code:

```swift
do {
  let response = try await session.respond(to: prompt)
  print(response.content)
} catch {
  // Prompt for an API key.
}
```

**Comment 1.** This asks for an API key whatever went wrong. Foundation Models errors reach that clause too, including guardrail, context length and decoding failures, and so do transport errors. A prompt that exceeds the context length would send the user to a key form.

**Comment 2.** The package has a case for the situation this code is after: `ClaudeError.missingCredential`. Match it in its own clause and show the key prompt there. Place that clause ahead of the general `catch`, which then handles the framework and transport errors.

Suggested change:

```swift
do {
  let response = try await session.respond(to: prompt)
  print(response.content)
} catch ClaudeError.missingCredential {
  // Prompt for an API key.
} catch {
  // Foundation Models errors (guardrails, context length, decoding) and transport errors.
}
```

**Comment 3.** The description calls the dependency "our Messages API client." Please reword it. The package is not a general-purpose Anthropic Messages API client. It offers Claude as a Foundation Models provider along with the types that configure it.

**Comment 4.** An API key is fine for simulator iteration, but don't release a build with one bundled, since it can be extracted from a shipping app.